**How do I get one more plugin into a Claude Tag Bundle that lists 205?**

Cut the list in the same request or beforehand. In the Claude Tag API (beta, Claude Enterprise only), a request that adds a plugin can contain at most 200 distinct IDs in `plugin_ids`, and more returns `400` with `plugin_limit_exceeded`. Starting from 205, keep at most 199 of the existing plugins and include the new one. The limit applies only when something is added, so sending the 205 back unchanged is accepted, and so is a shortened list of 203. Choose what to drop with care, because an update removes every plugin that you leave out and you can't always add removed plugins back.